A storage destination and the Amazon S3 bucket behind it are separate things in Enterprise Frontier Safeguards (EFS, beta). On Claude Platform, deleting the destination ends Anthropic's use of the bucket but removes nothing from it. Transcripts, Safety Cases, and your team's responses can still be inside, readable by anyone who has access to the bucket and its key. Empty the bucket, earlier file versions included, before anyone uses it for customer-owned storage again.